A training coordinator at a coding bootcamp wants every classroom machine to behave identically for a twelve-week course. She fears that plugins, or the coding engine itself, will update in the middle of a lesson series.

In Claude Desktop on 3P, the key `disableAutoUpdates` covers the plugins: it stops automatic plugin updates in local Code sessions. There is one exception. A user who sets Claude Code's `FORCE_AUTOUPDATE_PLUGINS` variable still gets the updates, so a student could end up with newer plugins than the rest of the class.

The engine is a separate matter. The embedded Claude Code engine never self-updates, whether or not this key is set, because the app's own updater manages its version. She does not need a setting to stop the engine from updating itself.